A real estate coordinator notices that Apple has billed her for Claude Pro again, even though her personal account on the work email closed after her company claimed its domain under Claude Enterprise.

She bought the plan through the Apple App Store. Anthropic can't directly cancel or refund a Pro, Max, or Ultra subscription purchased that way, and Apple continues to charge until the subscriber cancels, closed account or not. She has to end it herself through her Apple ID settings:

1. Open the Settings app on the iPhone or iPad.
2. Tap her name at the top, then tap "Subscriptions."
3. Find the Claude subscription and tap "Cancel Subscription."

These steps apply whether she chose "Bring what you can," chose "Start fresh," or let the deadline pass.